`remove` and `sign_out` on `client.beta().organization().users()` are distinct beta methods in the Anthropic Rust SDK, each aimed at one organization user. `remove(UserRemoveParams)` calls `DELETE /v1/organizations/users/{user_id}` and returns `UserRemoveResponse`. `sign_out(UserSignOutParams)` calls `POST /v1/organizations/users/{user_id}/sign_out` and returns `BetaOrganizationUser`. The method for taking a user out of the organization is named `remove`, not `delete`.

```rust
// params is a UserSignOutParams; returns BetaOrganizationUser
client.beta().organization().users().sign_out(params).await
```